`ICustomizedUIMgrEvent` is one of the Custom UI event interfaces in Zoom Windows Meeting SDK v6.7.2.26830. It has 3 methods, and the partner-built Zoom plugin's guide states that all 3 are always required. They report that the SDK destroyed a video container, a share render or an immersive container. The first two receive a pointer to the destroyed object, and the third takes no parameters.

```cpp
class CustomUIMgrEventListener : public ICustomizedUIMgrEvent {
public:
    void onVideoContainerDestroyed(ICustomizedVideoContainer* pContainer) override;
    void onShareRenderDestroyed(ICustomizedShareRender* pRender) override;
    void onImmersiveContainerDestroyed() override;
};
```